While tidying a Python connector that takes in podcast recordings from Claude, Amara deleted two constants that seemed like boilerplate. In a later test she sent a request with no credentials at all, and her tool ran anyway.

The two names were `AUTH` and `TOKEN_VERIFIER`, which provide sign-in in Anthropic's Python sample for file uploads (`mcp` 2.3.0, experimental MCP extension `io.modelcontextprotocol/files`). Both must stay in the server. Without them, a call with no token reaches the tool, which is exactly what Amara saw.

She defines both herself. `AUTH` is an `AuthSettings` from the SDK: its `issuer_url` is the URL of her authorization server, and its `resource_server_url` is her connector's address. `TOKEN_VERIFIER` is an object whose async `verify_token` method returns an `AccessToken` for a valid token and `None` for one that is invalid, expired, or issued for another server.